For a Claude-made Home Screen widget to refresh as a person travels, the setting to turn on is Update when you move. It brings an iOS request to always allow location, permits background location access, and takes effect across every location widget the person has. iOS Settings is where that permission can be changed whenever they like. Custom widgets in Claude for iOS are in beta on the Pro, Max, and Ultra plans.